# Runbook: the nightly consistency check on your Access Transparency log failed

This runbook applies to a scheduled job that verifies an organization's Access Transparency transparency log on Claude Platform (beta, served through the Compliance API). The job saves a checkpoint after each successful run. A checkpoint is a short signed text document that Anthropic publishes whenever the log grows, and it carries a signature from one or more of the log's signing keys.

**1. Know what the job asked.** It checked a consistency proof between last night's checkpoint and tonight's. Such a proof demonstrates that the newer checkpoint extends the older one purely by appending, with nothing dropped or edited in between.

**2. Confirm that both checkpoints name your log.** Each one states an origin, the log's size when it was issued, and a root hash committing to every leaf (log entry). The origin should read `axt.anthropic.com/<your organization UUID>` in both. That string is fixed for as long as the organization exists, so two different origins mean that the job compared checkpoints from two different logs.

**3. Consider the two conditions that the check is built to expose.** Verification against a checkpoint you hold fails if:

- an event already committed to the log was afterwards deleted or rewritten there, or
- the history served tonight differs from the history served to you earlier.

Ordinary growth triggers neither. New entries go only at the end of the log, and no event can be slipped into a stretch you have already verified.

**4. Do not overwrite the saved checkpoint.** It is what lets you demand proof that everything it covered is still present, unmodified and in its original order. Protection against a rewritten history comes from the checkpoints in your own keeping, so replacing last night's copy with tonight's unverified one would discard your basis for comparison.